`slack_channels.create`, given only `instructions` for a new Slack channel, returns `null` for the five other fields: `enabled`, `model`, `environment_id`, `guest_policy` and `reply_mode`. They are `null` in `settings` (what the channel stores) and in `sources` (where each stored value comes from). The method belongs to the Claude Tag API (beta, Claude Enterprise only), which manages Claude in Slack. `sources.instructions` lists the channel as the origin:

```json
"instructions": [
  {
    "type": "slack_channel",
    "slack_channel_id": "slch_011CZkZmRt4vNq8sHbYw2KdX"
  }
]
```